Turning a Zoom authorization code into tokens takes one request with three ingredients: a body of `grant_type=authorization_code&code=${code}&redirect_uri=${REDIRECT_URI}`, an `Authorization: Basic` header holding base64 of `clientId:clientSecret`, and `Content-Type: application/x-www-form-urlencoded`. The request is POSTed to `https://zoom.us/oauth/token`. When it fails, the Express.js example in the Zoom plugin's authentication guide, in Anthropic's knowledge-work-plugins repository, records the response data from the error and returns a 500 status:

```javascript
} catch (error) {
  console.error('OAuth error:', error.response?.data);
  res.status(500).send('Authentication failed');
}
```

This exchange happens inside the example's `/auth/zoom/callback` route.